**Questions and answers: Hugging Face tools for Claude**

*How many search tools come with the Hugging Face listing in the Claude marketplace?*

There are five. They are named `model_search`, `dataset_search`, `paper_search`, `space_search` and `hf_doc_search`.

*Does each search tool have a matching details tool?*

No. The listing includes only two details tools, `model_details` and `dataset_details`. They share their subjects with `model_search` and `dataset_search`. No details tool is named for papers, spaces or docs.

*What is the total number of tools?*

The listing names ten. The five search tools and two details tools account for seven, and the remaining three are `hf_whoami`, `gr1_flux1_schnell_infer` and `gr2_0_abidlabs_easyghiblis_ndition_generate_image`. The table shows the breakdown.

| Group | Count | Tool names |
|---|---|---|
| Search | 5 | `space_search`, `model_search`, `paper_search`, `dataset_search`, `hf_doc_search` |
| Details | 2 | `model_details`, `dataset_details` |
| Other | 3 | `hf_whoami`, `gr1_flux1_schnell_infer`, `gr2_0_abidlabs_easyghiblis_ndition_generate_image` |

*What does Claude gain access to through this listing?*

According to the listing's description, it provides access to Hugging Face Hub information and to Gradio AI applications. The tagline puts the number of those applications in the thousands: "Access the Hugging Face Hub and thousands of Gradio Apps".

*Where is the listing, and how does someone add it?*

The page is at claude.com/marketplace/plugins/hugging-face. It carries a button labeled "Add to Claude", which is how the Hugging Face listing is added, and that button opens in a new tab.